**Path rules for plugin.json**

The path rules in Anthropic's `plugin-structure` skill govern the custom component paths that a Claude Code plugin declares in its `plugin.json` manifest. A path must be relative to the plugin root and must start with `./`. Absolute paths cannot be used. A field can take an array when components live in multiple locations, as the skill's `agents` example shows:

```json
{
  "name": "plugin-name",
  "agents": ["./agents", "./specialized-agents"]
}
```